Seasonal menu planning at a restaurant group leaves behind dozens of Claude projects, and a developer's purge script emails the same "ask for a better key" alert for every refused delete. Some of those alerts can never be fixed with a key.

For projects in the new projects experience and their files, Claude's Compliance API puts a code in `error.details.error_code` on a 403 `permission_error` caused by organization settings. The Python script should route on it:

```python
code = body["error"].get("details", {}).get("error_code")
if code == "organization_requires_own_api_key":
    action = "resend with the organization's own key"
elif code == "organization_compliance_restricted":
    action = "stop"
```

The first code is solved by resending with a Compliance Access Key (`sk-ant-api01-...`) that covers only the project's organization. The second should not be retried. If that content has to be deleted, the route is the group's Anthropic representative.